Skills that nobody loads should be removed from a shared agent's skill library. Finding them takes a view of how often each skill is used, alongside what each one costs in context. In Step 5, Upkeep, of Anthropic's single-agent-loop-kit, under the heading "Keep the skill library healthy", the command named for showing both of those things is:

```
/skill-doctor
```